An endpoint engineer named Marcus looks after a mixed fleet of Macs, Windows laptops and Linux workstations. His agency has early access to the Claude Code command-line tool in Claude for Government, and he wants to know which part of the setup lives on the machines and which part lives in the portal.

The work is split in two. Every device, whether it runs macOS, Windows or Linux, needs managed settings, which are administrator-deployed settings that send users to the agency's Claude for Government sign-in. The organization's own Claude Code settings are set on the **Config** page instead.

Marcus cannot skip the device half, because the organization's settings reach Claude Code only after a user has signed in. The required device keys are `forceLoginMethod`, `forceLoginGatewayUrl` and `env`.